A graduate student uses Claude.ai on her own account. Her spectrophotometer readings arrive as text files, and she has been pasting them into a spreadsheet template that breaks whenever the export looks slightly different. She wants Claude to standardize the files for her.

The Instrument Data to Allotrope skill fits, since it converts raw instrument outputs into Allotrope Simple Model (ASM) JSON or flattened 2D CSVs. An individual Claude.ai user installs it in these steps:

1. Download the ZIP file for the `instrument-data-to-allotrope` skill.
2. Open skills in Claude and select Add.
3. Choose the upload option, then select the skill's ZIP file.

If skills or the Add option is not visible, she searches Settings for "Code execution" and makes sure it is on. Someone on a Team or Enterprise plan contacts the team admin instead.